Phase 3 (Validate) of the `oncall-setup` skill in Anthropic's oncall-kit repository begins with holdouts: resolved incidents set aside for testing the drafted triage playbooks. The skill tells Claude to hold out 5–10 of them that were not used in Phase 1, the phase that mines incident history. If history is thin, Claude uses the most recent incidents and says so. The holdouts should span the failure classes and include page-severity incidents where they exist. When none exist, the results file must state that the paging dimension is untested.